**Q: Has Runway used its ads product on its own marketing? I'd like real numbers.**

It has, and the figures are Runway's own. According to Runway, using Runway Ads, its Claude-based agent for creating, publishing and measuring ads, lifted its output from 77 ads a week to about 900, roughly 12x. Runway also reports twice the return on ad spend, 34% higher conversion and 41% lower cost per subscriber. On revenue, the company attributes more than $100M in additional annual recurring revenue directly to its performance marketing. These results appear in Anthropic's case study on Runway.